Accuracy, flexibility and comprehension of scientific content were the areas where Claude 3.7 Sonnet consistently beat other models in one biotech company's evaluation, Anthropic's case study says. The tests were domain-specific benchmarks built from real scientific data and workflows. The company that ran them was Benchling, which chose Claude in Amazon Bedrock for its R&D platform after that evaluation.